# Code review: a `PATH` wrapper as the corporate launcher for Claude Code

**The change under review.** A platform team wants every Claude Code process to start through its corporate launcher, a program that applies sandboxing, network controls, or credential injection. The pull request installs a wrapper script named `claude` in `/opt/corp/bin` and adds one line to the shared shell profile:

```bash
export PATH=/opt/corp/bin:$PATH
```

**Comment 1: background agents skip the wrapper.** Sessions from `claude agents`, `--bg`, and `/background` don't run in the terminal that dispatched them. They're hosted by a per-user supervisor process that launches on demand and outlives the shell. The supervisor and its workers start Claude Code from a fixed path and never search `PATH` for `claude`, so this script is bypassed by every background agent, however early its directory appears.

**Comment 2: use the setting built for this.** Configure `processWrapper`. It puts the launcher in front of the supervisor, its workers, and the other background processes that the launcher feature covers.

**Comment 3: don't swap one export for another.** `CLAUDE_CODE_PROCESS_WRAPPER` is the environment-variable equivalent, and it wins over `processWrapper` if both are present. Adding it to this shell profile would be the wrong delivery route. Ship it through managed settings or `~/.claude/settings.json`.

**Comment 4: the rollout needs a stop step.** A supervisor that is running when the setting lands holds on to the launch configuration it began with. Add this command after the deployment:

```bash
claude daemon stop --any
```

The next `claude agents` or `--bg` then brings up a new supervisor that honors the launcher.

**Verdict:** changes requested.